On `GET /v1/compliance/activities`, the Activity Feed of the Compliance API, `transparency_log_leaf_index` is an integer field limited to two activity types: `anthropic_access` and `cmek_preserve`. Both are Access Transparency events. An event of either type includes the field whenever it has a leaf, meaning an entry in the organization's transparency log, which is in beta. No other activity type ever carries the field.